Waiting a week to learn whether a cron line was right is how a hiking-club app's developer once lost a newsletter. This time, after setting up a weekly trail roundup agent, he wants confirmation on the spot.

Creating a scheduled deployment in Claude Managed Agents (beta, header `managed-agents-2026-04-01`) returns a deployment object. Its `id` has a `depl_` prefix, and it reports `status`, `paused_reason` and a `schedule` containing `last_run_at` and `upcoming_runs_at`:

```json
{
  "id": "depl_01xyz",
  "status": "active",
  "paused_reason": null,
  "schedule": {
    "type": "cron",
    "expression": "0 20 * * 5",
    "timezone": "America/New_York",
    "last_run_at": null,
    "upcoming_runs_at": ["2026-05-09T00:00:00Z", "2026-05-16T00:00:00Z", "2026-05-23T00:00:00Z"]
  }
}
```

The field to check is `schedule.upcoming_runs_at`, which lists the next fire times and confirms that the schedule parsed as intended. Those timestamps reflect the exact configured schedule, but execution is jittered by up to 15% of the interval between runs, floored at 5 seconds and capped at 9 minutes.